**Q: With tracing on, how do spans from programs run through Claude Code's Bash tool get tied to the main trace?**

They are linked through an environment variable named `TRACEPARENT`, in the W3C format. According to the changelog for Claude Code 2.1.97 and 2.1.98, Bash tool subprocesses inherit `TRACEPARENT` when OTEL (OpenTelemetry) tracing is enabled. The purpose is that child-process spans, the trace records made by those subprocesses, correctly parent to Claude Code's trace tree. The behavior is conditional on OTEL tracing being enabled. Version 2.1.97 lists it as an improvement to Bash tool OTEL tracing, and 2.1.98 lists it as an addition.